**Q: I'd rather not hard-code timeouts when my Zoom RTMS bot goes to production. Is there a suggested way to configure them?**

Use environment variables. The RTMS (Real-Time Media Streams) bot guide in the partner-built Zoom plugin, in Anthropic's anthropics/knowledge-work-plugins repository, recommends that for production. Its `loadConfig()` function follows the pattern `parseInt(process.env.NAME) || default`, for example:

```javascript
connection_max_attempts: 
    parseInt(process.env.RTMS_CONNECTION_MAX_ATTEMPTS) || 5,
```

The function reads eight variables:

- `RTMS_CONNECTION_TIMEOUT_MS`
- `RTMS_CONNECTION_MAX_ATTEMPTS`
- `RTMS_CONNECTION_RETRY_DELAY_MS`
- `RTMS_RECONNECT_MAX_ATTEMPTS`
- `RTMS_RECONNECT_BASE_DELAY_MS`
- `RTMS_KEEPALIVE_INTERVAL_MS`
- `RTMS_KEEPALIVE_TIMEOUT_MS`
- `RTMS_WEBHOOK_WAIT_TIMEOUT_MS`

A variable left unset falls back to its default. The keep-alive interval is also wrapped in `Math.max(..., 3000)`, which holds it to at least 3 seconds.